**Claude mentioned a non-member. Did they get notified?**

*Quick one: Claude Tag @-mentioned our designer, who isn't in the Slack channel. Will she see it?*

That depends on the channel type, because Slack handles Claude's mention the same way it handles any message posted by an app. If the channel is public, she is notified in her Activity view, even though she never joined. If the channel is private, she receives no notification, and the message stays hidden from her until somebody invites her in. Claude can't add anyone to a channel, so that invitation has to come from a person. When you want her to follow the thread, invite her yourself.